Keisha coordinates shipping for a bicycle parts brand. A retailer emails quoting its own reference number for a purchase and asks where the boxes are. She wants to know whether Claude can trace an order through to its shipments.

The Pipe17 connector for Claude lists a group of tools for looking up orders, fulfillments and shipping in Pipe17:

```
get-order
get-orders
get-order-by-external-id
get-order-routing
get-fulfillment
get-fulfillments
get-fulfillments-by-order
get-shipments-by-order
get-shipping-request
```

By their names, `get-order-by-external-id` fits Keisha's starting point of an outside reference, while `get-fulfillments-by-order` and `get-shipments-by-order` fit the follow-up about what has gone out. The data Claude reads comes from the sales channels, ERPs, warehouses and 3PLs (third-party logistics providers) connected to her Pipe17 account, and Claude sees only what her Pipe17 user can see.